Developers who want to expose tools, resources or prompts to other applications need a server, while those who want their application to connect to such servers need a client. Both jobs are covered by the official SDKs of the Model Context Protocol (MCP). A team building an MCP server and a team building an MCP client can therefore start from the same family of official libraries, choosing the one for their programming language.